A bakery chain's founder, Tomás, has no accounting training and wonders whether he can post month-end numbers straight into the ledger once an AI tool has helped draft them. The journal-entry-prep skill in Anthropic's Finance & Accounting plugin, kept in the anthropics/knowledge-work-plugins repository, answers this near the top of its instructions: "This skill assists with journal entry workflows but does not provide financial advice. All entries should be reviewed by qualified financial professionals before posting." The skill offers best practices, standard entry types, documentation requirements and review workflows, but it presents these as assistance with the workflow only. For Tomás the order of steps follows directly. An entry is drafted with the skill's help, a qualified financial professional reviews it, and only after that review is it posted. The wording covers all entries, with no exception for small or routine ones.